A consortium data manager collects submissions from three labs. One lab measured expression and chromatin in the same cells, the second measured only expression, and the third only chromatin. She asks whether the incomplete datasets must be left out.

According to the MultiVI reference in the scvi-tools skill of Anthropic's bio-research plugin, they can stay: MultiVI can integrate datasets that have only one modality, so full multiome (RNA plus ATAC), RNA-only and ATAC-only data go in together. Cells with both modalities are marked in the MuData object `mdata`:

```python
mdata.obs['modality'] = 'paired'  # For cells with both
```

For RNA-only cells, the ATAC data should be missing/NaN. For ATAC-only cells, the RNA data should be missing/NaN. With the data arranged that way, the reference states that MultiVI handles this automatically during training.